**Q: Which biology benchmarks does Anthropic cite for Claude Opus 4.8?**

Three areas are named on Anthropic's Claude for Life Science Teams page: BioPipelineBench, single-cell RNA analysis and structural biology. Anthropic says that with Opus 4.8, Claude showed notable improvements in biology benchmarks including those three. The claim is Anthropic's own, and it is specific to Claude Opus 4.8. It appears under the heading "Built for scientific complexity," where Anthropic lists analyzing genomic data, synthesizing hundreds of papers and designing experiments as work that teams can do with Claude.